**LaTeX to PDF (Claude marketplace plugin)**

LaTeX to PDF is a plugin listed in the Claude marketplace at claude.com/marketplace/plugins/latex-to-pdf. Its listing describes it as a way to get a document as a PDF and names five kinds: a resume, a CV, a cover letter, a paper or a set of slides. The name points to the method, since each document is compiled from LaTeX, a typesetting language, into the PDF that the user receives. The listing page carries an "Add to Claude" link.